Kwame's automation at a Claude Enterprise company logged a confusing pair of results while removing a team's Claude Code configuration: first a `503`, then on the second attempt a `404`. His alerting marked the job as failed.

The job most likely reached its goal, and the error code confirms it. In the beta Claude Code Managed Settings API, a delete of an RBAC Group's managed settings that returns `503` may have applied anyway. When the retry of `DELETE /v1/organizations/claude_code/managed_settings/rbac_groups/{rbac_group_id}` then returns `404` with `rbac_group_managed_settings_not_found` in `error.details.error_code`, the settings are gone.

Kwame can treat that exact sequence as success. He should match on the code, not only the status, since a missing `anthropic-beta: ce-claude-code-managed-settings-2026-10-06` header also yields `404`.